Giorgos Watanabe's company encrypts its data with keys it manages itself. His script for creating Claude's Slack access sets gets HTTP 400 on every attempt, even with a valid name and the right headers.

The request body is not the problem. Create Bundle in the beta Claude Tag API (`POST /v1/organizations/claude_tag/bundles`), which makes a named set of access for Claude in a Slack channel or workspace, is not supported where customer-managed encryption keys are involved. Two codes in `error.details.error_code` tell the cases apart. `cmek_operation_unsupported` means the organization uses customer-managed encryption keys. `cmek_not_ruled_out` means the organization may use them. Both arrive with status 400, and Giorgos should expect the first.